**Has anyone on the engineering side commented publicly on how Ramp's teams took to Claude Code?**

Austin Ray, a Senior Software Engineer, is quoted in the Ramp portion of Anthropic's article "Fix software bugs faster with Claude," published on October 28, 2025. His words were: "When we discovered Claude Code, our teams immediately recognized its potential and integrated it into our workflows." The quotation appears alongside the results that Anthropic reported for Ramp's use of Claude Code, which include 50% weekly active usage across engineering teams and an 80% reduction in incident triage time.